**When does the server compel a model to use a tool?**

Web tools are the only trigger. A self-hosted Claude Managed Agents server issues a request that forces a model to call one tool solely in order to run a `web_search` or `web_fetch` call. If a model doesn't accept such requests, the operator can rule them out for that model entirely. To do so, give the model's entry in the file-only `models.settings` map the field `forced_tool_choice_supported: false`.